**Worked example: reconstructing the history of one agent session**

A developer wants a timeline for an agent session on the API platform whose ID is "session_01HX...". She reads the Claude API compliance activity feed, `GET /v1/compliance/activities`, and finds four activities with that `session_id`:

| Order | `type` | Extra identifier |
|---|---|---|
| 1 | `platform_agent_session_created` | none |
| 2 | `platform_agent_session_resource_added` | `resource_id`: "resource_01HX..." |
| 3 | `platform_agent_session_resource_deleted` | `resource_id`: "resource_01HX..." |
| 4 | `platform_agent_session_archived` | none |

The first activity records the creation of the session. Session-level events such as created, archived and deleted each have a required `session_id` string.

The second activity says that a resource was attached. It has two identifiers: `resource_id` names the attached resource and `session_id` names the session it was attached to.

The third activity says that an attached resource was removed. Its `resource_id` matches the one in the second activity, so the same resource came and went. Its `session_id` is the session that the resource belonged to.

The fourth activity records an archive. Had the session been deleted from the API platform, the type would have been `platform_agent_session_deleted`.

This plain Python function pairs additions with removals to find resources that have no removal in the collected activities:

```python
def without_removal(activities, session_id):
    added, removed = set(), set()
    for a in activities:
        if a.get("session_id") != session_id:
            continue
        if a.get("type") == "platform_agent_session_resource_added":
            added.add(a["resource_id"])
        elif a.get("type") == "platform_agent_session_resource_deleted":
            removed.add(a["resource_id"])
    return added - removed
```

For the four activities above, the result is an empty set.